At a logistics company, an engineering manager called Dana wants to hand bug tickets to Claude the way she hands them to teammates, by picking an assignee. On her personal public project this worked, but in the company's private repository Claude cannot be chosen.

Both repositories use the Claude Code GitHub Action (anthropics/claude-code-action), which can activate on issue assignments. The difference is the kind of repository. In a public repository, assigning @claude to an issue should work without trouble. A private organization repository only allows assignment to users who belong to that organization, and Claude is not one of them.

For the company repository, the action's FAQ says that a custom user has to be made. Dana creates such a user for her organization's repository instead of trying to assign @claude directly.